**Q: A teammate mentioned "three arms" for our Claude Fable 5.2 migration. What are they, and does it apply to us?**

It applies if your project already has an eval. Claude Fable 5.2 has preserved thinking: each thinking block's `signature` records the conversation that produced it, and rewriting earlier turns invalidates the blocks that follow. The three-arm protocol validates your migration against the eval as an A/B/C experiment:

- **Arm 1:** your current harness, represented by its existing eval score.
- **Arm 2:** the same current harness with `drop_block`, which drops invalidated thinking instead of failing the request.
- **Arm 3:** the fixed harness, also with `drop_block`.

All three use one frozen input set, and `drop_block` lives in the eval runner's configuration, never in production code.